Finance at a wedding-planning marketplace wants a one-line cost note for two features: a vendor-matching engine that is moving from Claude Opus 4.8 to Claude Opus 5, and a guest-message drafter on Claude Sonnet 5. The developer's spreadsheet still assumes that both get more expensive.

Neither assumption matches what Anthropic announced. Claude Opus 5 launched on July 24, 2026, at $5 / $25 USD per MTok (million tokens), the same pricing as Claude Opus 4.8, so the matching engine's rate stays as it was. For Claude Sonnet 5, the introductory $2 / $10 USD per MTok became the standard price on August 10, 2026. Anthropic said then that the increase to $3 / $15 USD per MTok, previously scheduled for September 1, 2026, would not occur. The developer deletes the $3 / $15 row and keeps the Opus row unchanged.